**Q: Quick status check for a planning doc: what release stage is Claude Managed Agents in, and on which platforms?**

Its status is beta on all four platforms that offer it:

- Claude API
- Amazon Bedrock
- Claude Platform on AWS
- Claude Models on Google Cloud (Anthropic managed)

The beta header value is `managed-agents-2026-04-01`. In a raw HTTP request it looks like this, and the SDK sets it for you:

```
anthropic-beta: managed-agents-2026-04-01
```

Add one caveat to your plan. On Amazon Bedrock, Claude Platform on AWS and Claude Models on Google Cloud (Anthropic managed), some features and some session behavior are different from the Claude API, so check the differences for the platform you intend to use.